To keep one invoice from being paid twice, the check has to come before coding: compare the vendor and the invoice number together, flag any pair that matches, say where each copy came from, and let the owner confirm. A vendor statement is never allowed to generate an entry by itself. These are the duplicate-payment instructions that Anthropic gives Claude in the ap-processor skill, which covers accounts payable in its Small Business plugin.